Each Monday, a developer at a publishing house on Claude Enterprise asks an organization owner to download a spreadsheet of claude.ai events, then loads it into a database by hand. Older events are out of reach, and the rows never show what a chat contained.

Those gaps are limits of the claude.ai audit log export, which is significantly narrower than the Claude Compliance API. Its lookback window is capped, it offers only a CSV download, and it gives no access to chat, file, or project content.

For ongoing programmatic use, the team should standardize on the Compliance API. `GET /v1/compliance/activities` returns the Activity Feed of events as JSON to any key with the `read:compliance_activities` scope. For Claude Enterprise organizations, a Compliance Access Key carrying the relevant scope also reads claude.ai chats, files, and projects.